A cloud administrator has finished the Google Cloud side of a setup and sent Mateo, a mobile developer, a long resource path and an email address that belongs to no human. Mateo wants Claude to respond to issues on his repository through the company's Google Cloud project, and he doesn't know where the two values go.

Both become repository secrets for the Claude Code GitHub Action running through Google Cloud's Agent Platform. The long path is the full resource name of the Workload Identity provider, the piece that trusts GitHub's OpenID Connect token. It goes in `GCP_WORKLOAD_IDENTITY_PROVIDER`. The email address identifies the service account that the workflow impersonates, and it goes in `GCP_SERVICE_ACCOUNT`. The workflow's authentication step uses both:

```yaml
- name: Authenticate to Google Cloud
  id: auth
  uses: google-github-actions/auth@v2
  with:
    workload_identity_provider: ${{ secrets.GCP_WORKLOAD_IDENTITY_PROVIDER }}
    service_account: ${{ secrets.GCP_SERVICE_ACCOUNT }}
```